While iterating locally on Claude Managed Agents, a developer can watch a session live in the Console and skip parsing its event stream. Printing a link after session creation makes the session UI one click away. Building it takes the session ID and a workspace value, and the second is absent from the session response. An API key from the org's Default workspace can use `default`; otherwise the workspace ID must be taken from the Console URL bar or from configuration. The link follows the pattern `https://platform.claude.com/workspaces/{workspace}/agents/sessions/{session.id}`.